The team behind a hotel review app sends groups of guest reviews to the Claude API for checking. Their prompt asks which reviews are problematic, and their code hunts through the written answer with regular expressions to fill a moderator queue.

A batch moderation prompt can replace that workaround by asking for a fixed JSON shape that lists all messages containing violations. With each review tagged by an ID in the prompt, the instruction reads:

```text
Respond with ONLY a JSON object, using the format below:
{
  "violations": [
    {
      "id": <message id>,
      "categories": [list of violated categories],
      "explanation": <Explanation of why there's a violation>
    }
  ]
}
```

The `violations` array has an entry for each flagged review. Its `id` identifies the message, `categories` lists the unsafe categories it violated, and `explanation` says why. Inside a Python f-string, the braces are doubled as `{{` and `}}`.